A podcast producer relies on the actions in the Mac app where she writes show notes. She would like an AI assistant to see which ones exist and trigger them, so that she does not have to start each one by hand.

The app is Drafts, and the Drafts plugin in the Claude marketplace covers this need. It is a Model Context Protocol (MCP) server, meaning that it supplies tools an AI assistant can call, and it reaches the Drafts app on macOS through AppleScript. Running actions programmatically is part of its stated purpose.

Two of its tools deal with actions. One is `drafts_list_actions`, named for listing them, and the other is `drafts_run_action`, named for running one. Together they correspond to the producer's two wishes.